**Q: For pushing raw audio in the Zoom Video SDK, I assume the length argument of the send call is the sample count. Correct?**

Not quite: `length` is the buffer size in bytes. The Zoom plugin's "Send Raw Audio" example for Windows (anthropics/knowledge-work-plugins) gives this signature for `IZoomVideoSDKAudioSender::send()`:

```cpp
ZoomVideoSDKErrors send(
    char* data,        // PCM audio buffer
    unsigned int length,    // Buffer size in bytes
    int sampleRate         // Must be 32000
);
```

`data` points to the PCM audio buffer, `length` counts its bytes, and `sampleRate` must be 32000. A 20 ms mono chunk holds 640 samples, so the value to pass is 1280. The method returns a `ZoomVideoSDKErrors` value, and the sender object arrives through the virtual mic's `onMicInitialize` callback.